The "customer's own bucket and key" option of Enterprise Frontier Safeguards (EFS) is meant for two cases. A platform, meaning a business that serves its own customers with Claude, picks it when a customer has to keep safety data inside the customer's cloud account, or when a customer has to be able to revoke their key. The option doesn't suit a platform that needs its prompts kept from the customer. In that case the platform should be the one holding the bucket.